What keeps an agent's `bash` commands contained in self-hosted Claude Managed Agents? The worker, the program that executes those commands, provides no containment, so the boundary is the environment around it. Two setups supply such a boundary by launching every session's worker in a separate container or pod: the Docker Compose stack and the Helm chart named `cma-sandboxes`.